**Pull request: pass the container ID to follow-up code execution calls**

*Problem.* Our Python service uses the Anthropic Python SDK and the Claude API's code execution tool, which runs commands in a sandboxed container. Step one has Claude save a file and step two asks Claude to use it. Step two omitted `container`, so it ran in a new container without the file.

*Change.* The second call now sets the top-level `container` argument of `client.messages.create()` to the ID returned by the first call.

```python
client = anthropic.Anthropic()
tools = [{"type": "code_execution_20250825", "name": "code_execution"}]

response1 = client.messages.create(
    model="claude-opus-5-6",
    max_tokens=4096,
    messages=[{"role": "user", "content": "Write a file with a random number and save it to '/tmp/number.txt'"}],
    tools=tools,
)

response2 = client.messages.create(
    container=response1.container.id,  # added
    model="claude-opus-5-6",
    max_tokens=4096,
    messages=[{"role": "user", "content": "Read the number from '/tmp/number.txt' and calculate its square"}],
    tools=tools,
)

print(response2.to_json())
```

*Notes for reviewers.*

- `container` sits next to `model` and `messages`. It is not a field of the tool definition.
- The second `messages` list holds only the new user message. The number reaches step two through `/tmp/number.txt` in the reused container, not through conversation history.
- The first call leaves `container` out on purpose, which gives it a new container.
- Containers expire 30 days after creation. A request that references an expired one returns an error and must be resent without `container`.

*How to verify.* In the printed JSON, look under `usage`. Alongside `input_tokens` and `output_tokens` there is a nested object of the form `"server_tool_use": {"code_execution_requests": 1}`, which shows code execution activity. Execution time is tracked separately from tokens, so the token counts alone do not describe it.